**Controlling whether and how Claude reasons before answering**

A developer who wants Claude to work through a problem before replying has to consider the target model as well as the setting. The same value can be accepted by one Claude model and refused by another, and on certain models no reasoning happens unless the request turns it on. Before reusing a configuration on a different model, confirm its supported types in the Models API under `capabilities.thinking.types`. All of this is set in one place in a Claude API request, the field named `thinking`.